Some Claude features depend on the provider through which Claude is used, so tool selection should come after that question is answered. An organization should first find out whether its teams reach Claude directly or through a cloud provider, and it should identify what has to remain in its own network. Anthropic's authors included this advice among the prerequisites in their December 17, 2026 article, "The path to an AI-native SDLC".